Errors and pauses can look like endings, but a client reading a self-hosted Claude Managed Agents stream should stay connected through both. After a `session.error`, the turn may still finish because the server can try the failed model call again. An idle event with the stop reason `requires_action` means that a tool call is pending. Leave the loop only on other `session.status_idle` events or on `session.status_terminated`, as this Python helper decides:

```python
def should_stop(event):
    if event.type == "session.status_idle":
        return event.stop_reason.type != "requires_action"
    return event.type == "session.status_terminated"
```